**Who changes what when a division gets a new sign-in app**

Tunde administers the Claude organization for one division of a construction group. His engineers are moving to a new sign-in application, and he isn't sure which changes are his and which belong to headquarters.

In Claude centralized management, the work is divided. Parent owners and admins manage identity providers (single sign-on applications) and domains, so connecting the new application and pointing a domain at it is their job. As a child organization admin, Tunde keeps the group-to-role mappings for his own organization, chooses which identity provider each mapping applies to, and sees which identity provider each synced group came from.

He asks a parent admin to add the identity provider, then maps its groups to roles himself. Connecting multiple identity providers is in beta for parent organizations enrolled in centralized management, on Enterprise plans and Claude Platform.